Information spread across a CRM in one tab, a dashboard in another and a niche internal tool in a third calls for an assistant that holds on to context while the person switches among them. Claude in Chrome is the Claude product for this need. It is a browser extension with a Google Chrome sidebar, and its context carries over from tab to tab and from task to task.